A community radio station's playlist researcher lives on a volunteer's desktop, and it goes silent whenever someone switches that machine off. It was built with the Claude Agent SDK, which runs the agent in a process the station has to operate.

Claude Managed Agents (beta, header `managed-agents-2026-04-01`) changes the host: the agent runs in Anthropic's infrastructure. The volunteer keeps the mental model, because agents, tools and sessions are concepts in both products. Most of the port consists of matching each SDK configuration object to its API-side equivalent. In Python, `ClaudeAgentOptions(...)` becomes one `client.beta.agents.create(...)` call, and `ClaudeSDKClient(...)` or `query(...)` becomes `client.beta.sessions.create(...)` followed by sending and receiving events.

One piece stays local. The function behind a custom tool still executes in the station's own process. On Amazon Bedrock, some migration details differ.